**`OOMKilled` in a Binder Gauntlet cluster job**

`OOMKilled`, according to the troubleshooting table in Binder Gauntlet's cluster guide (anthropics/life-sciences), likely means the container hit its memory limit. That limit concerns host memory, not GPU memory. The remedy is to raise it, and the table notes that alignment-based and diffusion-based predictors need more. Running out of GPU memory looks different: it shows in the job's log, and the fix is smaller batches or one predictor per job.